Chiara writes Node.js reporting scripts for an e-commerce shop. Her company's remote MCP server exposes many database tools, and she has been listing approved tool names one by one while their definitions crowd the context.

The TypeScript Claude Agent SDK handles both problems in one `query()` call. A wildcard in `allowedTools` pre-approves all tools from the server, and `auto:5` activates tool search (on-demand tool loading) when deferrable definitions reach 5% of the context window.

```typescript
import { query } from "@anthropic-ai/claude-agent-sdk";

try {
  for await (const message of query({
    prompt: "Find and run the appropriate database query",
    options: {
      mcpServers: {
        "enterprise-tools": { type: "http", url: "https://tools.example.com/mcp" }
      },
      allowedTools: ["mcp__enterprise-tools__*"],
      env: { ...process.env, ENABLE_TOOL_SEARCH: "auto:5" }
    }
  })) {
    if (message.type === "result" && message.subtype === "success") {
      console.log(message.result);
    }
  }
} catch (error) {
  console.log(`Session ended with an error: ${error}`);
}
```

Chiara swaps in her own server's URL. The try/catch is there because a single-shot `query()` throws after yielding an error result.